Turning a site visit into a signable proposal can begin with just a voice memo and some photos. From those, Claude drafts a document that follows the business's own format and bases its price on the last three deals; it becomes ready for signature only after the owner's approval. Anthropic includes this proposal workflow in Claude for small business.